**Typing the data a built-in tool returns**

Code that handles responses from Claude Code's built-in tools does not need hand-written interfaces in TypeScript. The Agent SDK ships output schemas for built-in tools as types that match the response data each tool actually produces, such as `GrepOutput` or `WebFetchOutput`. They are exported from the `sdk-tools` subpath of the package, `@anthropic-ai/claude-agent-sdk/sdk-tools`.

```typescript
import type { GrepOutput, WebFetchOutput } from "@anthropic-ai/claude-agent-sdk/sdk-tools";
```